**What exactly does an exclusion skip?**

*Before I exempt our data team from Inference hooks, I'd like the fine print. Who qualifies, and what stops applying to them?*

Two conditions must hold for a member of your Claude Enterprise organization: they're assigned an excluded role, and they're set to **Custom roles**. Holding the role alone isn't enough. The roles you can exclude are custom ones your organization created; built-in roles aren't offered.

The exclusion covers that user's interactive sessions, which are left out of inspection by your AI security server. If **Check files** is on (file checks are in beta), the member's files go unchecked as well, and your organization's file size limit doesn't apply to them.